The command `ant auth login` authenticates the `ant` CLI for the Claude API. It opens a browser-based OAuth flow against the Claude Console, stores the resulting credentials locally, and from then on the CLI calls the API with them.

```bash
ant auth login
```

Hosts that have no browser are served by the CLI's other authentication options.